**Adding a federation rule or seeing the existing ones from TypeScript**

An organization's federation rules live at the Claude API path /v1/organizations/federation_rules. A POST there makes a new rule, and a GET there lists the rules. Developers using the Anthropic TypeScript SDK reach both requests through one namespace, `client.organization.federation.rules`. The POST is the `create` method, whose result has the type `FederationRule`. The GET is the `list` method, whose result has the type `FederationRulesPageCursor`. Neither call needs an ID argument; each accepts only a params object.

```
// POST /v1/organizations/federation_rules
client.organization.federation.rules.create({ ...params })

// GET /v1/organizations/federation_rules
client.organization.federation.rules.list({ ...params })
```